**Who runs the remote Microsoft 365 connector for Claude Desktop on 3P, and where does our data go?**

Anthropic hosts it. The remote connector lets Claude reach your organization's Outlook, OneDrive, SharePoint, and Teams data, and that traffic passes in transit through Anthropic's infrastructure, which is based in the United States. Anthropic neither collects nor stores any data that transits the server.

Keep a second path in mind as well. Anything Claude reads through the connector becomes part of the conversation, and the conversation is sent to your organization's inference provider. An email or SharePoint file that Claude opens therefore crosses Anthropic's connector server without being stored there, and its content then travels to your inference provider as conversation content.